**I pasted a huge document into a request and it bounced. Did I break the schema?** *New to Claude Managed Agents and not sure whether to fix my fields or shrink my input.*

The status code settles it. Managed Agents (beta) answers 413 with error type `request_too_large` when the request body exceeds the maximum allowed size; the remedy there is a smaller body. It answers 400 with error type `invalid_request_error` when the request is malformed or a required parameter is absent; in that case, fix the structure or add what is missing. The type name sits in the JSON response under `error.type`, and the neighboring `error.message` describes what went wrong in readable text.